Work that splits into research, review and writing can be spread across a few narrowly scoped agents running in parallel, with a coordinator handing out the tasks. As the setup matures on Claude Managed Agents, each specialist can receive its own model and tools, and an escalation tier on Opus can be added. This multiagent design comes from Anthropic's `CMA_coordinate_specialist_team` cookbook, and the examples bank of the launch-your-agent skill names it the "Specialist team" archetype.